For a year, a nonprofit's grant finder has searched only foundation websites through the Messages API. The team is rebuilding it on Claude Managed Agents and expects to rename every setting in its saved list of foundations.

No renaming is needed. Managed Agents uses the same field names, `allowed_domains` and `blocked_domains`. What changes is the location: the fields move from the tool in the request to the `web_search` and `web_fetch` entries of the agent toolset.

The contents need three checks before the move:

1. Count the entries, because each list holds at most 64 domains.
2. Confirm that every domain is ASCII, since the Messages API accepts Unicode entries and Managed Agents does not.
3. Strip any path from domains listed for `web_fetch`.

Because the feature is in Beta on Managed Agents, the rebuilt tool also sends the `managed-agents-2026-04-01` beta header.